Two preparations apply only to teams that deploy a Claude Enterprise MCP tunnel with Argo CD and need to fix its domain or ID. The first keeps edits from going live too early: automated sync rolls out each edit the moment it's made, so it's switched off before anything is changed. The second is to write down the present value of one setting and then make it `false`. That setting is `setup.skip`.